**Flashcards: listing tag keys in the Claude Enterprise Admin API**

These cards cover project tags, the beta feature that labels claude.ai projects so that reports can group Claude Enterprise usage and cost.

**Front:** An owner says, "I created a tag in claude.ai." What will the Admin API call it?
**Back:** It is a tag key, the reporting category such as `cost_code` or `team`. Together with a value such as `CC-4410`, it forms a project tag.

**Front:** Which Anthropic Python SDK call returns those keys?
**Back:** This one does, with the Admin API key read from `ANTHROPIC_API_KEY`:

```python
client = anthropic.Anthropic()

for tag_key in client.beta.organization.apps.project_tag_keys.list():
    print(f"{tag_key.key}: {tag_key.id}")
```

**Front:** Which keys come back, and in what order?
**Back:** The organization's active tag keys come back, with the newest first.

**Front:** That code sets no beta header. Is something missing?
**Back:** Nothing is missing. Every request to the project tag endpoints needs `ce-project-tags-2026-10-09` in the beta header, and the SDK and the `ant` CLI both send it for you. Use the latest version of whichever one you choose.

**Front:** What is the top-level shape of a List Project Tag Keys response?
**Back:** It has `data`, an array of `project_tag_key` objects, and `next_page`, which can be `null`.

**Front:** Name the fields on each object besides `type`.
**Back:** They are `id` (for example `tkey_011CBw5RtN2mKq8sHbYx3LdZ`), `key`, `allow_any_value`, `created_at` and `archived_at`.

**Front:** An organization has 35 active tag keys. Does one default response hold them all?
**Back:** It doesn't. A response holds at most 20 tag keys unless you request more.